**Q: With Maven Bio, does Claude only get short citations, or can it actually read the underlying documents?**

It can read them. For evidence-based analysis, the Maven Bio listing in the Claude marketplace says that the connector lets Claude search and read five types of document: FDA filings, SEC filings, clinical papers, press releases and conference abstracts. These are available in three forms, as full text, as structured sections or as extracted citations. Citations are therefore one option among three, alongside the complete text and the section-by-section form. Among the connector's listed tools are search_documents and read_document.